A ski resort's snow report writer, built in Go, gets a 400 back from the Claude API right after someone edits the `Thinking` field of `anthropic.MessageNewParams`. The credentials and the messages have not changed, so the first thing to check is whether the thinking setting suits the model named in the request.

Two settings in the Anthropic Go SDK are refused by particular models:

- `ThinkingConfigParamOfEnabled`, which gives Claude a fixed token budget for reasoning, is rejected on Fable / Mythos 5/5.1/5.2, Opus 4.7+ and Sonnet 5+.
- `OfDisabled`, which switches reasoning off, is rejected at every effort level on Claude Opus 5.6, Claude Sonnet 5.6 and Claude Opus 5.5. Claude Opus 5 rejects it only when effort is `xhigh` or `max`.

The report writer runs `claude-opus-5-6`, which always thinks, so leaving `Thinking` unset clears the error. Depth is then adjusted with `Effort` under `OutputConfig`.